`aws cloudformation deploy` installs the Enterprise Frontier Safeguards (EFS) storage template as one stack:

```
aws cloudformation deploy --stack-name anthropic-storage-<RoleDigest value> --region us-east-1 --template-file <file> --capabilities CAPABILITY_NAMED_IAM --parameter-overrides OrganizationId=... BucketName=... RoleDigest=...
```

`RoleDigest` is the 20-character value that makes the stack's role names unique. After the deploy, press "Test setup" in the Claude Console. The command shows `us-east-1`, but when the Console displays a different region, put that region in the command, since "Test setup" rejects a bucket located anywhere other than the region entered in the Console.